Two MCP servers at a food bank, one for volunteer shifts and one for delivery routes, both receive tokens from the same self-hosted Claude Managed Agents server. A developer notices that a token meant for shifts also opens the routes server, because his code stops after verifying the signature.

These agent identity tokens are JWTs that name the calling agent, and a receiver should accept one only when its contents also check out:

* `iss` equals the issuer URL, where the public keys are published.
* `aud` equals this receiver's own audience.
* `exp` lies in the future.
* `iat` does not lie in the future.
* `typ`, in the token's header, is `agent+jwt`.
* `token_use` is `agent`.

The `aud` comparison fixes his bug, provided each server has its own audience. All of these conditions must hold together, along with the signature and an access rule that allows the token's `agent_id`.